Making a Claude Managed Agents deployment fire automatically on a recurring basis takes a cron expression and a timezone, and neither can be left out once a schedule is configured. A deployment does not need a schedule at all. With the Anthropic Terraform provider, the two values go in a `cron` object under the optional `schedule` argument of `anthropic_beta_deployment`:

```terraform
schedule = { cron = { expression = "0 9 * * 1-5", timezone = "America/Los_Angeles" } }
```